The founder of a small architecture studio is stepping back, and Ingrid, the office's systems person, must hand the Zoom account to a new owner. She also wants to see which domains are tied to the account.

Three operations of the Zoom Accounts API cover this, as listed in the Accounts reference of the Zoom plugin, a partner-built Claude plugin in anthropics/knowledge-work-plugins:

```
PUT /accounts/{accountId}/owner             UpdateTheAccountOwner
GET /accounts/{accountId}/managed_domains   accountManagedDomain
GET /accounts/{accountId}/trusted_domains   accountTrustedDomain
```

Updating the account owner uses `PUT`, unlike the settings updates, which use `PATCH`. Managed domains and trusted domains are separate lists with separate endpoints, so Ingrid makes two `GET` calls to see both. All three paths sit under `https://api.zoom.us/v2`, and their exact scopes are found on each operation's API Hub page.